A beekeeping-advice app is being evaluated, and its developer has drafted an extra score page that borrows a charting library and a web font from a CDN. She would like to double-click the file and have it work with no server behind it.

Claude's eval and hillclimb workflow, which grades test cases and tries variants of an app round by round, has a default for pages written by hand beyond the generated `report.html`: load nothing from the network. CDN scripts, fonts and images all go. The page also declares this policy in a `Content-Security-Policy` meta tag:

```html
<meta http-equiv="Content-Security-Policy" content="default-src 'none'; script-src 'unsafe-inline'; style-src 'unsafe-inline'; img-src data:">
```

Her chart code and styles move inline, and images become `data:` URIs. The finished page opens from `file://`, and the eval data stays on the machine.